**Questions a product team asks before launching Sign in with Claude**

Sign in with Claude is in beta, so its endpoints, parameters and behavior can change.

*Can it be the only login method?*
Every account should have a second way in. Some people in Claude Enterprise organizations can't sign in with Claude, and that includes people who originally signed up with it.

*Will we hear about it when someone deletes their Claude account?*
No notification comes from Anthropic. The person can't sign in with Claude from then on. What happens to their account in your product is your decision.

*What must users see at signup?*
Section 2 of the Linked Identity Terms obliges you to maintain a privacy policy covering Sign-In Data, meaning details such as the user's name and email address. Show that policy and your own terms before the account is created.

*How long may we keep Sign-In Data?*
You must delete it within 30 days after the user's account with you closes or at their request. The exception is data that law requires you to keep.

*Our authentication library can merge accounts that share an email address. Should we switch that on?*
Leave it off unless the library obeys all of the rules for creating and linking accounts. Those rules include looking up the ID token's `sub` claim (the user's stable identifier for your app) first, comparing addresses exactly, and honoring `email_verified`. When that claim is absent, the user has to log in to the matching account once to prove ownership. The same restriction applies to a database upsert on the email address.